Claude Code's `/diff` panel, which opens beside the conversation in fullscreen mode and shows uncommitted changes, is described in Anthropic's changelog as a way to review what Claude is doing while it does it. The changelog says that users can "catch a wrong turn early, without switching windows or running git diff." Review therefore takes place next to the conversation, during the editing itself.